**Go SDK: which setting tells me if the limited-sandbox restrictions apply?**

*Can't find `allowed_hosts` in our Go code. What do I check?*

Look for `AllowedHosts`, which is the name in Go and C#. Java and PHP spell it `allowedHosts`, and it's `allowed_hosts` otherwise. For a Claude Managed Agents (beta, header `managed-agents-2026-04-01`) cloud sandbox with `limited` networking, the Claude API restrictions apply when two conditions hold together:

1. The allowed hosts setting lets code in the sandbox reach `api.anthropic.com`.
2. That code calls the Claude API.

If both are true for your Go project, the API can reject some of those calls, depending on what each one does and which Claude organization owns its key. Affected calls need to move out of the sandbox.